**Which request flag turns on async mode for compaction?**

*I've hunted for something like an async option on the Claude API compaction request. What do I set?*

Nothing, because no such flag is involved. Background compaction (beta `compact-2026-09-04`) sends the very same request as the regular compaction loop, with `compaction={"type": "summarize"}` in the Python SDK, and gets the same summary block back. How you continue from the summary, and how you handle an error or a missing summary, also stay as they are. What makes it "background" is your own application: it launches the call with whatever concurrency tool the language offers, such as a `ThreadPoolExecutor` in Python, and moves on to the next turn without waiting.